**Fields of a URL-referenced image block**

A URL-referenced image block gives the Claude Messages API the address of a picture. In the Python example below, its `source` object has two keys: `type`, set to `"url"`, and `url`, set to the address. The block contains no `media_type` and no `data`, both of which appear in the base64 form of an image block.

```python
{
    "type": "image",
    "source": {
        "type": "url",
        "url": "https://platform.claude.com/docs/images/vision-example.jpg",
    },
}
```